**Q: So my Claude Pro monthly payment went through just a few days ago, and of course now I've decided I'd prefer the annual plan. Do I forfeit the rest of the month I paid for, or do I need to ask someone for it back?**

Neither. When you switch a Claude Pro plan from monthly to annual billing, whatever time is still unused on your current monthly subscription is credited to your first annual invoice. The credit is automatic, so there is no request to make.

You can check it on that invoice, where it is listed as its own line item. To make the switch, open Settings > Billing and click "Adjust plan" next to your Pro subscription details.